**Q: Where can I see if spans are reaching my OpenTelemetry endpoint from Anthropic?**

The `anthropic_beta_telemetry_destination` data source in the Anthropic Terraform provider reports this under `delivery_health.traces`, which holds the most recent results of span deliveries to the destination. It has three read-only string fields:

- `last_error`: a message describing the most recent failed delivery, or `null` if no delivery has failed yet.
- `last_error_at`: the time of that failure, null until a delivery first fails.
- `last_success_at`: the time of the most recent successful delivery, or `null` if none has succeeded yet.

```hcl
data "anthropic_beta_telemetry_destination" "example" {
  destination_id = "tdst_..."
}

output "last_success_at" {
  value = data.anthropic_beta_telemetry_destination.example.delivery_health.traces.last_success_at
}
```